**Under what circumstances would an agent loop skip storing Claude's reply, and what does that do to results that arrive later?**

*I'm building on Claude API async tools and writing the error handling now.*

Two cases are typical: the response came back empty, or `max_tokens` cut it off in the middle of a tool call. Once either response is left out of `messages`, the last `user` message your application sent is still the final entry. When a tool result becomes ready, it goes into that same message.

A message can contain only one result for each call. Before adding a result, look for a `tool_result` block with the same `tool_use_id`, because an existing block for that call has to be replaced or kept as it is.